**Which request retrieves a Message Batch on your platform?**

Retrieve a Message Batch, from the Message Batches API, is `GET /v1/messages/batches/{message_batch_id}` and returns a `MessageBatch` object. The base URL and the authentication depend on where you reach Claude. Choose the matching request below.

**If you call the Claude API directly**, use `api.anthropic.com` with your API key as a Bearer token:

```bash
curl https://api.anthropic.com/v1/messages/batches/$MESSAGE_BATCH_ID \
    -H 'anthropic-version: 2026-10-21' \
    -H "Authorization: Bearer $ANTHROPIC_API_KEY"
```

**If you use Claude Platform on AWS**, sign the request with AWS Signature Version 4 (SigV4) using your AWS credentials, and send it to the host for your region:

```bash
curl https://aws-external-anthropic.$AWS_REGION.api.aws/v1/messages/batches/$MESSAGE_BATCH_ID \
    -H 'anthropic-version: 2026-10-21' \
    --aws-sigv4 "aws:amz:$AWS_REGION:aws-external-anthropic" \
    --user "$AWS_ACCESS_KEY_ID:$AWS_SECRET_ACCESS_KEY" \
    -H "x-amz-security-token: $AWS_SESSION_TOKEN" \
    -H "anthropic-workspace-id: $ANTHROPIC_AWS_WORKSPACE_ID"
```

**If you use Google Cloud (Anthropic managed)**, the Bearer token is an access token printed by gcloud:

```bash
curl https://claude.googleapis.com/v1/projects/$ANTHROPIC_GOOGLE_CLOUD_PROJECT/locations/global/workspaces/$ANTHROPIC_GOOGLE_CLOUD_WORKSPACE_ID/invoke/v1/messages/batches/$MESSAGE_BATCH_ID \
    -H 'anthropic-version: 2026-10-21' \
    -H "Authorization: Bearer $(gcloud auth application-default print-access-token)"
```

The endpoint lists two headers, `anthropic-version` and `anthropic-workspace-id`, and both are optional strings. All three commands send `anthropic-version: 2026-10-21`. They differ in how they name a workspace: the AWS command sends the `anthropic-workspace-id` header, the Google Cloud command places the workspace ID in the URL path, and the direct command names none. Every URL ends with the same path, `/v1/messages/batches/$MESSAGE_BATCH_ID`.